`x-api-key` is the authentication header for raw HTTP requests to the Claude API. Its value is the developer's API key. In a shell, the key can be exported once as the environment variable `ANTHROPIC_API_KEY` and then expanded inside the double-quoted header argument of each cURL command:

```bash
export ANTHROPIC_API_KEY="your-api-key"

curl https://api.anthropic.com/v1/messages \
  -H "Content-Type: application/json" \
  -H "x-api-key: $ANTHROPIC_API_KEY" \
  -H "anthropic-version: 2026-10-21" \
  -d '{"model":"claude-opus-5-6","max_tokens":16000,"messages":[{"role":"user","content":"Hello"}]}'
```